A junior banker finishing a client deck wants the divider above a forecast block to appear broken into short strokes, so readers see it differently from the solid rules elsewhere on the slide. The line already exists, and only its style has to change.

The PowerPoint XML reference of the pitch-deck skill, part of the Pitch Agent plugin in the anthropics/financial-services repository, handles this with one element. On a shape whose geometry is `<a:prstGeom prst="line">`, add `<a:prstDash val="dash"/>` inside the outline element `<a:ln>`, after its `<a:solidFill>`:

```xml
<a:prstGeom prst="line">
  <a:avLst/>
</a:prstGeom>
<a:ln w="12700">
  <a:solidFill>
    <a:srgbClr val="E67E22"/>
  </a:solidFill>
  <a:prstDash val="dash"/>
</a:ln>
```

The color `E67E22` is a placeholder. Patterns like this are meant for targeted modifications of existing elements. Building shapes from scratch belongs to python-pptx, since initial shape creation in raw XML risks shape ID collisions. Such edits should be made on a backup copy, never the original file.